An Interest Group (IG) in the Model Context Protocol (MCP) community, as defined by the proposal SEP-1302 (created 2025-08-05), brings together members who share an interest in some MCP sub-topic or context. Its goal is to facilitate discussion and knowledge-sharing among them. The focus is on collecting problems, and those problems may or may not turn out to be worth solving with SEPs (MCP proposals) or other community artifacts.